The smb-onboard skill in Anthropic's Small Business plugin specifies where brand findings from an owner's website are saved. Claude is told to store the resolved values, not the raw scrape, in the Brand colors and Logo fields of the `## Business context` block, following the format in `onboard-checklist.md`. Every later skill's artifact then reads the same finished tokens without re-deriving them.